On his Linux workstation, Rafael keeps large datasets on another drive and reaches them through a shortcut inside his project folder. He gave Claude Code's commands permission to write to that shortcut, but after updating, the writes stopped going through.

The Bash sandbox, which limits what shell commands can touch, changed in Claude Code 2.1.323. On macOS, Linux and WSL, it ignores write access granted through a symlink that sits in a writable folder and leads somewhere else, or leads to a path that doesn't exist.

Rafael's shortcut is exactly that kind of symlink: it lives in a writable folder and points elsewhere. The fix given in the changelog is to grant the real path. He replaces the symlink's location in his grant with the actual location of the dataset directory.